**How does Claude decide which upcoming regulations matter to my company, and can I check where it got them?**

Claude for legal teams includes a legal artifact, a ready-made template you can edit, for tracking regulatory change. It starts from your description of what your company does and where it operates. Claude then places upcoming laws and regulations on a timeline grouped by topic and scores each one for its impact on your business. For checking, every development on the timeline links to its official source, so a lawyer can read the original and confirm what is coming and when.